Before handing work to a colleague and leaving on holiday, Ibrahim, a contractor for a sports club's membership site, needs a record of what changed in the feature he just finished. Phase 7, Summary, is the last phase of the `/feature-dev` command in the Feature Development Plugin (anthropics/claude-plugins-official), and its goal is to document what was accomplished.

The command gives Claude two actions. It marks all todos complete, closing the list it created in Phase 1. It then writes a summary covering four items: what was built, the key decisions made, the files modified, and suggested next steps. Ibrahim can pass that summary on so his colleague knows which files changed and what might follow.